**Q: To get Claude to reason before it clicks, I have to pick a thinking token budget by hand, don't I?**

Not with adaptive thinking. Anthropic's May 13, 2026 article "Best practices for computer and browser use with Claude" describes it as a setting that replaces a manually chosen thinking token budget: Claude determines dynamically when to use extended thinking, and how much, based on the complexity of each request.

For computer use, this means Claude can think through what it sees on screen, plan interactions that take several steps, and correct itself before committing to a click or keystroke. The article's example turns it on for Claude Sonnet 4.6 with these arguments to `client.beta.messages.create`:

```python
model="claude-sonnet-4-6",
thinking={"type": "adaptive"},
output_config={"effort": "medium"},
```